**FAQ: calling Claude Haiku 5.5 from different platforms**

*Which string identifies the model on my platform?*
On five of the seven platforms the model ID is `claude-haiku-5-5`. Those five are the Claude API, Microsoft Foundry, Claude Platform on AWS, Claude Models on Google Cloud (Google managed), and Claude Models on Google Cloud (Anthropic managed).

*Both Amazon Bedrock and Claude Platform on AWS are AWS options. Do they share an ID?*
No. Claude Platform on AWS takes the plain `claude-haiku-5-5`. Amazon Bedrock adds a prefix and uses `anthropic.claude-haiku-5-5`. Amazon Bedrock (bedrock-runtime) uses a third form, `global.anthropic.claude-haiku-5-5`.

*When did the model come out, and what jobs suit it?*
Claude Haiku 5.5 was released on October 7, 2026. It is designed for workloads with many requests and little tolerance for delay. Classification, extraction, routing, and subagent tasks are the typical cases.

*Can I send it a screenshot?*
Yes. Claude Haiku 5.5 reads both text and images. What it returns is text.

*How large can a request and a reply be?*
The context window of Claude Haiku 5.5 holds 1M tokens. On the synchronous Messages API, output is capped at 128K tokens.

*How recent is its knowledge?*
Two dates describe this, and for Claude Haiku 5.5 they coincide. The reliable knowledge cutoff, meaning the date through which the model's knowledge is most extensive and reliable, is June 2026. The training data cutoff is June 2026 too. The October release date is therefore about four months later than either cutoff.